`append` onto a variadic parameter is an Important finding under the repository's own rules in `REVIEW.md` of anthropics/anthropic-sdk-go, the Anthropic SDK for Go. The stated risk is that the call can write into the caller's slice. Reviewers look for one of two replacements:

```go
slices.Concat // use this in place of append, or build a new slice
```